The `thinking` block type carries more than reasoning on Claude Fable 5.2. When the model writes an update between two tool calls, saying what it found and what it will do next, the Claude API returns that update as a progress-update `thinking` block. Whether the block contains any text depends on `thinking.display`, whose default, `"omitted"`, leaves it empty. A client built to draw `text` blocks and skip everything else can therefore show the user nothing for long stretches of an agentic turn while the model is working.